**Writing retry logic for a tagging job**

A job that sets project tags through the Claude Admin API (beta) needs two retry branches. One simply resends the request, and that is safe even for a `POST` whose change may already have been made, because a repeat leaves the same result. This branch handles `503` errors. The other reads the `retry-after` header, pauses for that many seconds, and then resends. It handles `429` errors.